Two values sit in a florist network's deployment notes: a permanent key for the older model proxy, and an application ID for the new proxy registered in Microsoft Entra ID. The developer of the delivery-planning agents wonders where to paste each one. On a self-hosted Claude Managed Agents server with `inference.provider: gateway`, neither is pasted as it stands.

With the `env` supplier, `inference.credentials.env.var` (`CMA_INFERENCE__CREDENTIALS__ENV__VAR`) holds the name of the environment variable that contains the key. The key itself stays out of the settings file.

```yaml
inference:
  credentials:
    supplier: env
    env:
      var: FLORIST_GATEWAY_KEY
```

With the `azure` supplier, `inference.credentials.azure.scope` (`CMA_INFERENCE__CREDENTIALS__AZURE__SCOPE`) holds the scope that the server requests tokens for. Write the application ID URI or the application ID of the gateway's app registration, then add `/.default`.

```yaml
inference:
  credentials:
    supplier: azure
    azure:
      scope: "<application-id>/.default"
```